A journalist covering new companies needs a named person and a number to show how much of a young startup's software is now written by machines instead of by hand.

She can find both in Anthropic's "The Founder's Playbook: Building an AI-Native Startup," a guide written for 2026, which cites Jared Friedman, a partner at Y Combinator (YC). Friedman says that YC startups today build their codebases with AI-generated code. The playbook quotes him directly: "A year ago, they would have built their product from scratch—but now 95% of it is built by an AI." To report it accurately, the journalist should attribute the 95% figure to Friedman and keep it tied to the YC startups he was describing. Anthropic offers the remark as a case in point for its view that agentic coding lets a founder ship what once took a team of engineers.